Tomasz coordinates a neighborhood library's monthly newsletter, which has a short column about tools that patrons ask about. This month several patrons mentioned Anthropic's products, and he wants one accurate line on what the company says about the privacy of the people who use them. His draft relies on a half-remembered remark from a podcast, and he would rather cite the company directly.

The Claude Help Center carries that statement. In its article on where to learn about Anthropic's privacy practices, Anthropic says that it respects the privacy of everyone who engages with its products. Tomasz can attribute the line to Anthropic and note that the stated commitment covers everyone who engages with the products. For readers who want more than one sentence, the same article points to Anthropic's Privacy Center, so his column can send them there.